Checking a page, reading the evidence, fixing the code and then checking again form a full accessibility check-and-fix loop with Accessfy. The loop operates on both a page and its source code. Within Accessfy Accessibility Checker – WCAG 2.2, a plugin that the Claude marketplace lists, the component that runs this loop is `accessfy-auditor`.